**I ignore `UserCustomToolResult` events in my Rust client, since I figured they only repeat what I sent. Is that safe with Claude Managed Agents?**

It isn't. In a Managed Agents (beta) stream, the server's result can arrive before the `AgentCustomToolUse` call it answers, and a call that already has a result should not be run. Record each `custom_tool_use_id`, remove it from the calls you approved but haven't run, and skip that ID when the call shows up:

```rust
let mut closed = std::collections::HashSet::new();

// `Event` is BetaManagedAgentsStreamSessionEvents; `approved` is your HashMap of pending calls
Event::AgentCustomToolUse(call) if closed.contains(&call.id) => {}
Event::UserCustomToolResult(result) => {
    approved.remove(&result.custom_tool_use_id);
    closed.insert(result.custom_tool_use_id);
}
```

Put the guarded arm above the arm that runs custom tools, so it matches first.